**Is there a quick way to spot deals that have stalled?**

I manage a pipeline and currently scan the CRM by hand to see what hasn't moved. We have @Claude in our sales channel.

**Answer:** Hand that lookup to Claude Tag. In a sales channel with the CRM connected, Claude can query the CRM for the deals sitting at a given stage and report how long each has been there. Write the stage name as your CRM has it, since Claude matches the CRM's stage and field names. If the stage is called "Proposal", you might send:

```
@Claude which deals are in Proposal, and how long has each been there?
```

The results cover only the CRM data visible to the login your admin connected.